Matters in the claude-for-legal regulatory-legal plugin carry one of three confidentiality levels: standard, heightened or clean-team. For the last two, the matter file has room to write down three things: the reason for the level, the people allowed to see the matter's files, and whether reading across matters is allowed for this one even when the `Cross-matter context:` setting is on globally. The matter-workspace skill's `matter.md` template puts these under the following heading:

```markdown
## Notes on confidentiality
```